An indie game developer named Yuki is building an inventory screen that will take several sittings. She wants to save progress as she goes and ask her collaborator for a review only when the screen is finished.

The README of Anthropic's Commit Commands Plugin suggests combining two slash commands in Claude Code for this: use `/commit` during development, then `/commit-push-pr` when ready. Its feature branch workflow looks like this:

```bash
# Develop feature across multiple commits
/commit  # First commit
# More changes
/commit  # Second commit
# Ready to create PR
/commit-push-pr
```

`/commit` suits routine commits along the way. `/commit-push-pr` commits, pushes to origin and opens a pull request (PR). It analyzes all commits in the branch, not just the latest, so Yuki's PR description draws on the full branch history. It needs the GitHub CLI (`gh`) installed and authenticated.